**Q: Once I remove the lookup tools for batching, my system prompt's step-by-step procedure has nothing to call. How should the prompt change?**

Turn the procedure into a reading order. When the Claude Cookbook's cost-optimization guide (August 9, 2026) converts its claims agent to single-shot Claude Batch API requests, no retrieval tools remain to sequence the investigation. It places the standard-investigation records first, ahead of the supplementary ones, and ends the user message with this Python string:

```python
"The case file above is complete and there is no way to request more records. "
"Review the claim record, the policy, the claim history, and the fraud-indicator "
"score in that order, as the standard investigation requires, then decide per the "
"manual by calling exactly one terminal tool."
```

A terminal tool is one that records the final decision.